Each night, Priya's script asks the Claude API for the revision history of a busy skill, and each night exactly 20 entries come back, although her team has clearly published more than that.

Twenty is the default page size of the List Skill Versions endpoint (`GET /v1/skills/{skill_id}/versions`). The optional query parameter `limit` controls how many results one page holds. It accepts numbers from 1 up to 1000, and when it is omitted the value is 20. Priya raises it to the maximum:

```bash
curl "https://api.anthropic.com/v1/skills/$SKILL_ID/versions?limit=1000" \
    -H 'anthropic-version: 2026-10-21' \
    -H "Authorization: Bearer $ANTHROPIC_API_KEY"
```

The parameter sizes a page and cannot exceed 1000, so her script still checks the response's `next_page` token, which is `null` only when no further results are available.